An organization on Claude Enterprise can decide how long its data is kept, from as little as 30 days up to indefinitely. The shortest retention window on offer is 30 days, and the longest has no end date. Administrators make this choice with the feature called Custom Data Retention Controls, and the organization's conversations in Claude are then retained under that policy.